**Worked example: walking a group with the Compliance API**

An administrator of a Claude Enterprise organization wants the roster of the Engineering group. The Compliance Access Key carries two scopes, since listing or retrieving groups needs `read:compliance_org_data` and listing members needs `read:compliance_user_data`.

**Step 1: list the groups.**

```bash
curl --fail-with-body -sS -G \
  "https://api.anthropic.com/v1/compliance/groups" \
  -H "x-api-key: $ANTHROPIC_COMPLIANCE_ACCESS_KEY" \
  -H "anthropic-version: 2026-10-21"
```

Results span role-based access control (RBAC) groups and SCIM-provisioned ones. Engineering comes back with ID `rbac_group_01P9qRsTuVwXyZa2BcDeFgHjK`. Its `source_type` is `scim`, meaning it was synced from an external identity provider through SCIM (System for Cross-domain Identity Management). A group built by hand in claude.ai would read `direct`. Its `roles` array holds `rbac_role_01N2pQrS8tUvWxYz5AbCdEfGh`, an ID that matches an entry from List Compliance Roles. With an ID already known, Get Compliance Group fetches that group alone.

**Step 2: list the members.**

```bash
curl --fail-with-body -sS -G \
  "https://api.anthropic.com/v1/compliance/groups/rbac_group_01P9qRsTuVwXyZa2BcDeFgHjK/members" \
  -H "x-api-key: $ANTHROPIC_COMPLIANCE_ACCESS_KEY" \
  -H "anthropic-version: 2026-10-21"
```

```json
{
  "data": [
    {
      "user_id": "user_01WxYzAbCdEfGhJkMnPqRsTu",
      "email": "priya@example.com",
      "created_at": "2025-06-01T10:00:00Z",
      "updated_at": "2025-06-15T14:30:00Z"
    }
  ],
  "has_more": false,
  "next_page": null
}
```

Larger results page with `limit` and `page` on both lists, the same parameters that the organization users endpoint accepts.

**Step 3: add names.** The record above gives an ID, an email and two timestamps. To print a full name, find that ID in the organization users list, where `user_01WxYzAbCdEfGhJkMnPqRsTu` has the `full_name` Priya Sharma.